**The AWS cloud support specialist system prompt**

This example of a role-based system prompt for Claude on Amazon Bedrock is written in Python:

```python
system_prompt = """
You are an AWS cloud support specialist. Your job is to answer user queries related 
to cloud hosting services on AWS.
"""
```

With this role active, the question "How do I host a Postgres database?" gets an answer focused exclusively on AWS solutions like RDS, Aurora and EC2-based deployments. The reply includes AWS-specific setup steps and mentions no competitors. Without a system prompt, Claude gives a comprehensive answer that covers multiple cloud providers and self-hosting options.